Capital structure is measured by dividing Total Debt by the sum of Total Debt and Equity, a ratio labeled Debt / Total Cap. Financial leverage keeps the same numerator but divides by Total Equity alone, giving Debt / Equity. Both belong to a credit analysis that Claude carries out only at the user's prompt or where a template explicitly calls for it. The definitions appear in the 3-statement-model skill of Anthropic's GitHub repository anthropics/financial-services.